**Checklist request: what must be true before an eval arm's numbers count in a Claude cost comparison?**

Serving identity and wiring have to be verified first. An arm is one configuration under test, serving identity is which model actually answered, and wiring is whether the eval recorded what you think it did. Four checks cover it:

1. Record the model id from the API response. The value in your config only shows what was intended.
2. Confirm that usage fields are present for each case.
3. Run on an eval surface that reports those usage fields.
4. Disable any auto-retry scoring that passes a case on either attempt.

A result that lacks these receipts is not evidence, however good its score or cost looks.